**Q: First Zoom app here! I've finished configuring it for Team Chat, but how do I actually try it on my own account?**

Use the app's **Local Test** page. The Team Chat environment setup guide in the Zoom plugin for Claude (anthropics/knowledge-work-plugins repository) gives these steps:

1. Click **Add App Now**.
2. Click **Allow** to authorize the app.
3. You are then redirected to your OAuth redirect URL, the callback endpoint you entered on the Basic Info page. For local development the guide uses `http://YOUR_DEV_HOST:4000/auth/callback`.

The same page has a **Preview Your App Listing Page** option. Click it to see how your app appears in the marketplace.